Turning an ordered set of text cards into a finished MP4 video is the stated job of one plugin in the Claude marketplace. Its developer says that the output includes animated titles, accent shapes and transitions, and that the file is kept in the user's MegaScenes library. The plugin, described by its maker as a motion card studio, comes from MegaScenes and is named Video Generator.